`prefix_mismatch_behavior` controls what the Claude API does when a replayed thinking block no longer matches the conversation that produced it. It applies to models with preserved thinking, including Claude Fable 5.1 and Opus 5.5+. With `"error"`, the request fails loudly, which is appropriate when a mismatch can only mean a bug. With `"drop_block"`, the reasoning after the edit point is lost and the request is still served. That second value degrades quality in exchange for availability and works as a stopgap.